`ZoomVideoSDKVideoAspect_Original` is an aspect value in the Zoom Video SDK for Windows, passed as the second argument to `subscribeWithView`. It shows the full shared content and letterboxes it if needed. The Zoom plugin's guide uses it when subscribing a window handle to a screen share canvas:

```cpp
ZoomVideoSDKErrors ret = shareCanvas->subscribeWithView(
    shareWindow_,
    ZoomVideoSDKVideoAspect_Original  // Show full content, letterbox if needed
);
```